**Upgrade errored out. Self-hosted Claude Managed Agents. Roll back now?**

Not yet. When the upgrade itself has failed, troubleshoot it first, because you might still be able to finish it.

A rollback, meaning a return from the new release to the one you ran before, is intended for a different case: the upgrade causes a problem that you can't fix. It can also be costly. The upgrade's database migration can't be reversed, and if the old release refuses the migrated database, you have to restore the backup and lose everything written since the backup started. Work through the upgrade failure, and move to a rollback only if a problem remains that you can't resolve.